The compliance-check skill, part of Anthropic's Legal Productivity Plugin, includes identity verification as the third intake step for data subject requests, which are individuals' requests about their personal data. It gives three instructions: confirm that the requester is who they claim to be, use reasonable verification measures proportionate to the sensitivity of the data, and do not require excessive documentation.